**`claudeCode.lockEditorGroups` and `claudeCode.openSessionsInActiveGroup`**

These two Claude Code VS Code extension settings deal with editor groups. `claudeCode.lockEditorGroups` (default `true`, extension v2.1.274 or later) locks the groups Claude starts for its tabs, so a file opened while a Claude tab is focused goes to another group. Turning it off leaves already locked groups locked until you unlock them. `claudeCode.openSessionsInActiveGroup` (default `false`, v2.1.335 or later) uses the active group for tabs opened from the sessions list when no editor group has Claude tabs.